**Troubleshooting entry: carrying older assumptions over to Claude Opus 4.8**

*Symptom: a 700,000-word archive was sized to fit in 1M tokens, but it no longer does.*
The estimate probably used about 750k words per million tokens, which describes Claude models from before the current tokenizer. Since Claude Opus 4.7 introduced that tokenizer, 1M tokens holds roughly 555k words, or 2.5M Unicode characters. At that ratio the archive is near 1.26M tokens and exceeds the 1M-token context window of Claude Opus 4.8.

*Symptom: a job needs 200k output tokens and cannot get them.*
The synchronous Messages API stops at 128K output tokens for Claude Opus 4.8. Reaching up to 300k requires both the Message Batches API and the `output-300k-2026-03-24` beta header. The model must also be eligible: Claude Opus 4.6, 4.7, 4.8, 5 or 5.5, Claude Sonnet 4.6, 5 or 5.5, or Claude Haiku 5.5.

*Symptom: existing code controls thinking through `budget_tokens`.*
That parameter belongs to extended thinking, the manual mode of earlier Claude models. Claude Opus 4.8 uses adaptive thinking, in which the model decides how much to think and the effort parameter steers the decision. Effort is the control to adjust.

*Symptom: the model ID copied from a Claude API project does not match the Amazon Bedrock one.*
Bedrock IDs carry prefixes that the Claude API's `claude-opus-4-8` lacks. Use `anthropic.claude-opus-4-8` on Amazon Bedrock, and use `global.anthropic.claude-opus-4-8` on Amazon Bedrock (bedrock-runtime).